**Q: If I give the legal-clinic `/deadlines` skill the service date, it'll calculate when my response is due. Correct?**

A: It won't. The `deadlines` skill in Anthropic's claude-for-legal legal-clinic plugin tells Claude not to compute or verify due dates, and says "The computation stays with the student and supervisor." What it applies is a plausibility "sanity band", a rough comparison of your date with typical ranges for the filing type. The band is scaffolding to catch gross errors in a student's own math and does not replace computing against the rule. If you haven't done the math yet, enter `[VERIFY]` as the due date, and the entry is written like this:

```yaml
due: [VERIFY]
```

No band check runs on that entry, because the check happens only when the student supplies a concrete date.